Because a podcast network's episode-tagging agent reaches its MCP server with no stored secret, the developer assumed that nothing else from a run would be kept either. He is surprised that transcripts from earlier sessions still exist.

Workload authorization grants, the beta, by-request Claude Managed Agents feature that lets an agent call an OAuth-protected MCP server as itself, remove the need to store a token. They don't alter how session data is kept. A Managed Agents session is a stateful resource, and its transcript persists until you delete it.

The feature is likewise not eligible for zero data retention (ZDR). One exception exists: self-hosted Managed Agents under Legacy ZDR. If the developer no longer wants the old transcripts, deleting them is a step that he has to take himself.